**Q: New to this. I haven't connected payroll or the Desktop connector. I'm guessing the close still runs, just with payroll unverified?**

A: That's right. Without a payroll connector (Gusto or QuickBooks Payroll), the `month-end-prep` skill in Anthropic's Small Business plugin skips Step 5a, the cross-check of payroll actually paid against the ledger. The close packet then has no Payroll sheet, and the summary says "no payroll connector". Your ledger's payroll expense lines still appear in the P&L, but they are unchecked. Receipts are handled differently, because that check is not dropped. The Desktop connector is what lets Claude scan a receipts folder, and without it the skill asks you to confirm receipt status for each flagged expense.